**Four habits from other mail clients that don't carry over to self-hosted Claude Managed Agents**

Experience with other SMTP clients can suggest settings that a self-hosted Claude Managed Agents server doesn't accept. These four assumptions affect the email it sends for risk detection alerts.

**"Any secure SMTP port will do."** The server speaks to the SMTP server through STARTTLS and has no other connection mode. With `mail.port` set to `465`, it won't start at all. Omit the setting and it uses `587`.

**"A friendly sender name makes alerts easier to spot."** `mail.from` takes a bare address. `cma-server@example.com` is acceptable, whereas `Agent Alerts <cma-server@example.com>` includes a display name and is not. Every entry in `mail.recipients` follows the same rule.

**"The username can go in now and the password later."** `mail.username`, the name used to sign in to the SMTP server, and `mail.password` are either both set or both absent. Half of the pair, whichever half it is, leaves the server unable to send email, and under some conditions it fails to start too. For an SMTP server that needs no sign-in, remove `username` and set no password.

**"The link in an alert can point at any URL."** Alerts link to `console.url` (`CMA_CONSOLE__URL`), the address where people open the console on the server. The value has to use `https` and can't have a path, so `https://cma.example.com` qualifies and `https://cma.example.com/console` doesn't. Plain `http` is usable in just one situation: when the address is a loopback address or `localhost`.